**Q: Our design has the MCP server asking the client's model to generate text through sampling. I heard it's being phased out, so what's the new protocol method that replaces it?**

There isn't one. Sampling was deprecated as of Model Context Protocol (MCP) version `2026-07-28` and is scheduled for removal, and the protocol does not define a replacement for requesting completions through the client.

New implementations should integrate directly with LLM provider APIs. For your design, the text generation step becomes a direct call to a provider's API and no longer goes through the MCP client. Elicitation doesn't fill this gap, because it requests information from the user, such as a confirmation or a choice, and not a completion from a model.